**How a customer's reply could make your machine send a file**

Text supplied by an outside party can cause a file's contents to be sent from the computer where you register a key. Imagine that the key name in a reply from an Enterprise Frontier Safeguards (EFS) customer reads `@.env`. Pass it along while adding the key through the Claude Platform Admin API, and the file's contents are sent instead of the literal text. Turn away any value with a character beyond letters, digits, `:`, `/`, `.`, `-` and `_`. The tool that interprets such a value as a file name is the `ant` CLI.